**Feeding one specialist's results to the next**

A workflow in Claude Code may have steps that build on each other, such as finding performance issues and then fixing them. You can assign the steps to different specialists with a request like this:

```text
Use the code-reviewer subagent to find performance issues, then use the optimizer subagent to fix them
```

Claude sits between the steps: it receives what the first worker found and supplies the pertinent context to the one that follows. Running subagents one after another in this way is known as chaining.